Before touching the live service, Hannah, a QA engineer at a travel booking company, wants a realistic fake record for unit tests of code that reads organization members. Her first fixture used the number 7 as an ID and a bare calendar date, and she suspects real replies look different.

The example response for Get User in the Claude API, `GET /v1/organizations/users/{user_id}`, gives her values to imitate:

```json
{
  "id": "user_01WxYzAbCdEfGhJkMnPqRsTu",
  "added_at": "2024-10-30T23:58:27.427722Z",
  "email": "user@example.com",
  "name": "Jane Doe",
  "role": "admin",
  "type": "user"
}
```

In this sample, `id` is a string beginning with `user_`, and `added_at` is a full timestamp with fractional seconds and a trailing `Z`. The `type` field holds `"user"`, while `role` holds `"admin"`. These are example values for one member, so Hannah uses them as fixture data without assuming every member's `role` is `"admin"`.